**Which roles administrators can modify or delete**

An administrator in a Claude Enterprise organization may want to know which RBAC (role-based access control) Roles are open to editing or removal. The Claude API's beta RBAC Roles API, restricted to Claude Enterprise organizations, flags them on each role object. A role that administrators are able to change and delete has `source.type` equal to `"custom"`. Match that exact value, since further `type` values may be added and a role that is not `built_in` is not necessarily custom.